**Anti-pattern and fix: copying fetched pages into a Claude system message**

A research agent on Claude Opus 5.5 uses the Messages API with a client-side tool that downloads web pages. Its developer wants the model to weigh each page carefully, so the tool loop copies the page text into a mid-conversation system message, an entry with `role` `"system"` inside `messages`.

**Why this is unsafe.** On the models that support these messages, including Claude Opus 5.5, Claude reads system content as operator instructions and follows it. A downloaded page placed there gains operator-level authority, and so would raw tool output or a retrieved document. Whoever wrote the page could then direct the agent.

**The fix.** The page text stays in its `tool_result` block, and the usual mitigations for jailbreaks and prompt injections remain in force. Only words that the developer wrote go in the system message:

```json
{
  "role": "system",
  "clear_at": "next_user_message",
  "content": "Name the page behind each claim."
}
```

This reminder is turn-scoped: `clear_at: "next_user_message"` stops it from rendering after the next user message arrives. It needs `mid-conversation-system-clear-at-2026-08-21` in the `anthropic-beta` header. It holds text and nothing else, so `tool_addition`, `tool_removal`, `output_config` and `cache_control` are all rejected on it. After it clears, later requests must still include it byte-for-byte.

**Where it goes.** Append the reminder right after the `user` turn that holds the `tool_result` blocks. A system message with content (`text`, `tool_addition` or `tool_removal` blocks) must directly follow a `user` turn or an `assistant` turn ending in a server tool result, must precede an `assistant` turn or close the array, and may never fall between a `tool_use` block and its `tool_result`. Any other position returns a 400 error.